On his company laptop, a QA analyst opens Claude Code's `/sandbox` panel to lift the shell command limits for one project, and the choice to switch them off isn't in the list.

The missing choice is **No sandbox**, on the **Mode** tab, which turns off Bash sandboxing for the current project. It can disappear when an administrator has turned on `allowManagedDomainsOnly` and the user has also enabled sandboxing in the user settings file. His `~/.claude/settings.json` contains:

```json
{
  "sandbox": {
    "enabled": true
  }
}
```

To bring **No sandbox** back, he removes the `sandbox.enabled` key from that file. The change reaches further than this one project: sandboxing then also turns off in any other project that relies on `~/.claude/settings.json` for it.